"How to Roadmap with Decisions Rather Than Dates" is a webinar available on demand on claude.com. Its featured speaker is Will Larson, CTO at Imprint. The session belongs to the Guest Lecture: Leadership in Engineering series, and its listing carries a disclaimer about that series: "Views expressed are the speakers' own, not Anthropic's."